# The HTTP layer under the Anthropic PHP SDK

The Anthropic PHP SDK gives applications on PHP 8.1.0 or newer access to the Claude API, with an interface made of named parameters, value objects and builders. For network traffic it depends on PSR-18, the PHP standard interface for HTTP clients. The SDK looks for an installed PSR-18 client and picks it up automatically.

That discovery step is why the install command names two packages:

```bash
composer require "anthropic-ai/sdk" "guzzlehttp/guzzle:^7"
```

The second package is Guzzle, the recommended client. It earns the recommendation through streaming: once Guzzle is the client that discovery finds, the SDK configures it for streaming and the developer has nothing more to set up.

## Why the client matters for streams

A stream from the SDK is a sequence of Server-Sent Events (SSE) that a `foreach` loop consumes. Events can only reach the loop one by one if the HTTP client hands over the response body incrementally. A buffering client does not do that. With such a client the loop yields all of the events together, at the moment the response completes.

## Two remedies

Installing Guzzle is the first fix for events that arrive in one batch. The second is to pass a streaming-capable PSR-18 client explicitly through the `streamingTransporter` request option:

```php
use Anthropic\RequestOptions;
use GuzzleHttp\Client as GuzzleClient;

$myStreamingClient = new GuzzleClient(['stream' => true]);
$client = new Client(
    requestOptions: RequestOptions::with(streamingTransporter: $myStreamingClient),
);
```

This example happens to use a Guzzle instance created with `['stream' => true]`, but the option accepts any PSR-18 client that is able to stream.